A mechanic's parts-finder agent looks up a vehicle's specifications, then searches catalog after catalog for compatible components. Old tool output gets cleared as the job grows. Since moving from Claude Opus 5.5 to Claude Opus 5.6, the developer worries that the specifications could disappear before the agent has noted them.

The clearing is done by context editing (beta), which removes tool results from the context. Claude 5.5 and earlier models get a warning before that happens, and Claude Opus 5.6 doesn't. An agent that saved its notes on that cue no longer has it.

First, check whether the agent still saves the results it needs in time, for example with the memory tool. If it doesn't, list the tools that return those results in the `exclude_tools` option. Here that means the specification lookup, while the bulky catalog searches remain eligible for clearing.